**How can I spot one person changing a lot of attestations quickly?**

*I want a heads-up if someone rips through our Security posture attestations much faster than normal. What numbers should I use?*

Group a person's Compliance API Activity Feed activities in your SIEM and count them in a sliding window. The sample rule, in no particular query language, looks like this:

```sql
type == "org_security_control_attestation_updated"
AND actor.type == "user_actor"
| group by organization_uuid, actor.user_id over a sliding 1 hour of created_at
| where count(distinct id) >= 10
```

Neither number is a recommendation: the threshold of 10 and the 1-hour window are examples. Look at your organization's own activity to see what is usual, and pick both values from that.